Three teams at a shopping-mall operator build on the Claude API in different languages: a PHP tenant portal, a C# back office and a Go worker. Each wants Anthropic's example function for long legal documents, and a search for the Python name finds nothing in their versions.

The function performs meta-summarization: it splits a document into 20,000-character chunks, summarizes each one with the single-pass summarizer, and creates a final summary from those. Its name varies by language:

| Language | Long-document function | Single-pass function it builds on |
| --- | --- | --- |
| Python | `summarize_long_document()` | `summarize_document()` |
| TypeScript, Go, Java | `summarizeLongDocument()` | `summarizeDocument()` |
| PHP | `$summarizeLongDocument()` | `$summarizeDocument()` |
| C# | `SummarizeLongDocument()` | `SummarizeDocument()` |

The portal team looks for `$summarizeLongDocument()`, the back-office team for `SummarizeLongDocument()`, and the worker team for `summarizeLongDocument()`. These are functions defined in the example code that call Claude.